Every model on Claude's newer tokenizer shares one trait: compared with Claude Haiku 4.5, it counts approximately 30 percent more tokens for the same input text. The group consists of Claude 4.7 and later models and Claude Haiku 5.5. Since a tokenizer is what converts text into tokens, the increase follows from the tokenizer and isn't unique to Claude Haiku 5.5. The percentage is approximate, and different texts grow by different amounts.